**The `mcp_tool_listing` content block**

An `mcp_tool_listing` block in the Claude beta Messages API holds the tool listing that an MCP server returned while an earlier response was being produced. It has `mcp_server_name`, the server's name as `mcp_servers` declares it, and `tools`, the entries exactly as the response listed them. If the assistant message is sent back unchanged with this block inside, the API uses the listing for the matching `mcp_toolset` and does not query the MCP server again.

```json
{
  "type": "mcp_tool_listing",
  "mcp_server_name": "inventory",
  "tools": [{"name": "lookup_item", "input_schema": {"type": "object"}}]
}
```